Users of the road trip planner quickstart can watch two agents talk to each other, because the review of a draft itinerary arrives on the chat's existing event stream. `session.thread_created` accompanies the spawning of a reviewer thread in the same session, `agent.thread_message_sent` carries the draft, and `agent.thread_message_received` brings back the critique that the planner waits for. The reviewer runs Opus and is the only roster entry of the planner, which is configured as a `multiagent` coordinator in Claude Managed Agents.